A family-history researcher tool asks Claude about census sheets, ship manifests and parish books. Its developer sorts each test case's labels alphabetically before export, and the eval report now groups rows by decade instead of record type.

The sorting is the cause. In the hillclimb state schema v2, the format of the `state.json` behind `report.html`, the `tags` array on an `Example` (one test case) is ordered. The UI clusters rows by `tags[0]`, the primary grouping key, and treats every later entry as a secondary filter. That first position replaces the singular `category` field of schema v1. The fix is to stop sorting and place the record type at the front:

```json
"tags": ["ship-manifest", "1890s", "handwritten"]
```

Rows then cluster under `ship-manifest`, while `1890s` and `handwritten` serve as filters.